A social media manager has a call starting in two minutes and cannot tie up her terminal while a clip renders. She wants to start it now and fetch it afterward.

The QuickDesign CLI supports this: she starts the job without `--wait`, which returns immediately, and captures the id with `jq -r '.request_id'`.

```bash
JOB=$(quickdesign video generate --provider seedance \
  --image https://cdn/foo.jpg --prompt "..." | jq -r '.request_id')
echo $JOB > /tmp/myjob.id

quickdesign video wait seedance "$JOB" --timeout 1800000 -o ./out.mp4
```

The last line can run minutes later, from another terminal or a cron tick. `wait` re-polls the BFF, the QuickDesign backend that holds the job, and downloads the file when it is ready. It prints the same JSON shape that `--wait` would have printed.